# Worked example: finding the roles of the Engineering group

An administrator of a Claude Enterprise organization wants to know which RBAC roles are attached to the group called Engineering. The List RBAC Groups endpoint of the Claude API, one of the beta organization endpoints and open only to Claude Enterprise organizations, answers the question.

The administrator runs this command:

```bash
curl https://api.anthropic.com/v1/organizations/rbac_groups \
    -H 'anthropic-version: 2026-10-21' \
    -H "Authorization: Bearer $ANTHROPIC_API_KEY"
```

Two headers go with the request. `Authorization` carries the API key as a Bearer token, expanded from the environment variable `ANTHROPIC_API_KEY`. The other one, `anthropic-version`, is optional and takes a string, here `2026-10-21`.

The 200 response reads:

```json
{
  "data": [
    {
      "id": "rbac_group_012rppKaSVsmTo6NqRDXQXNF",
      "created_at": "2024-10-30T23:58:27.427722Z",
      "name": "Engineering",
      "role_ids": [
        "rbac_role_016J8xVtKpDq3Wy9ZmN2hR4s"
      ],
      "source_type": "direct",
      "type": "rbac_group",
      "updated_at": "2024-10-30T23:58:27.427722Z"
    }
  ],
  "has_more": false,
  "next_page": "eyJjdXJzb3IiOiAicmJhY19ncm91cF8wMSJ9"
}
```

To locate the group, the administrator looks through `data` for the object whose `name` is `"Engineering"`. Its `id` is `rbac_group_012rppKaSVsmTo6NqRDXQXNF`. The answer is in `role_ids`, an array listing the group's RBAC role IDs, which here contains one: `rbac_role_016J8xVtKpDq3Wy9ZmN2hR4s`.

The same object offers a few more details. Its `type` is `"rbac_group"` and its `source_type` is `"direct"`. The `created_at` and `updated_at` fields both hold the timestamp `2024-10-30T23:58:27.427722Z`.